When an agent in Claude Managed Agents needs only a few known sites, name those and exclude everything else; when it needs the wider web minus some hosts, name the exclusions. The first approach is `allowed_domains`, the second `blocked_domains`, and they are mutually exclusive within one `configs` entry. Since each web tool carries its own list, confining both tools to a site means listing it twice:

```json
"configs": [
  { "type": "web_search", "name": "web_search", "enabled": true, "allowed_domains": ["arxiv.org"] },
  { "type": "web_fetch", "name": "web_fetch", "enabled": true, "allowed_domains": ["arxiv.org"] }
]
```